**Matching an ID prefix to a Workspace field in the Claude API**

A value beginning with `wrkspc_`, such as `wrkspc_01AbCdEfGhJkLmNpQrStUvWx`, appears in the `id` field of a Workspace. A string with the `ekey_` prefix fills `external_key_id`, and one with the `uprof_` prefix fills `user_profile_id`. A UUID like `f8a7b6c5-4d3e-4f1a-8b9c-0d1e2f3a4b5c` is the form taken by `compartment_id`. All four patterns come from the example response of the Claude API's beta Get Workspace endpoint, `GET /v1/organizations/workspaces/{workspace_id}`.